Four teams at a furniture retailer call Claude: order tracking in Java, the storefront in PHP, an internal reporting tool in Ruby and a search service in Rust. The tech lead wants all of them on `claude-opus-5-6`, and a single search of the codebase for one constant name keeps missing some services.

Each Anthropic SDK spells the constant for that model in its own way:

| SDK | Constant | In a request |
|---|---|---|
| Java | `Model.CLAUDE_OPUS_5_6` | `.model(Model.CLAUDE_OPUS_5_6)` |
| PHP | `Model::CLAUDE_OPUS_5_6` | `model: Model::CLAUDE_OPUS_5_6` |
| Ruby | `Anthropic::Model::CLAUDE_OPUS_5_6` | `model: Anthropic::Model::CLAUDE_OPUS_5_6` |
| Rust | `Model::ClaudeOpus5_6` | `.model(Model::ClaudeOpus5_6)` |

Java, PHP and Ruby share the uppercase `CLAUDE_OPUS_5_6` and differ in the prefix. Rust uses the mixed-case `ClaudeOpus5_6`, so the lead has to search for both spellings. `Model` is imported from `com.anthropic.models.messages` in Java, as `Anthropic\Messages\Model` in PHP and from `anthropic::types::messages` in Rust.